**Q: How does the drift check in Claude for Manufacturing's root-cause-capa skill work? Only out-of-limit points?**

It goes further than out-of-limit points. The SPC (statistical process control) drift check plots the measured characteristic across the run under investigation and the runs preceding it, against control limits computed in code. It then applies the standard run rules, and the skill names three: a run of consecutive points on one side of the centre, a sustained trend, and points beyond two sigma. When one of them fires, the skill tells Claude to say which rule triggered. The aim is to catch a process that is still fully in spec but clearly heading out.